Git repositories in self-hosted Claude Managed Agents fit two situations. The first is when an agent should review your code or answer questions about it. The second is when the agent's changes should land on a branch that your team can review. Files that don't live in a repository call for another approach: move the data in and out of the session.